# Troubleshooting: A Google Cloud Update Session Call That Does Not Match the Reference

**Situation.** A curl request for the Claude Managed Agents Update Session operation (beta) on Google Cloud (Anthropic managed) is not working as expected. Compare it line by line with Anthropic's example:

```bash
curl https://claude.googleapis.com/v1/projects/$ANTHROPIC_GOOGLE_CLOUD_PROJECT/locations/global/workspaces/$ANTHROPIC_GOOGLE_CLOUD_WORKSPACE_ID/invoke/v1/sessions/$SESSION_ID \
    -H 'Content-Type: application/json' \
    -H 'anthropic-version: 2026-10-21' \
    -H 'anthropic-beta: managed-agents-2026-04-01' \
    -H "Authorization: Bearer $(gcloud auth application-default print-access-token)" \
    -d '{"title": "Order #1234 inquiry"}'
```

**Check the address.** The host is `claude.googleapis.com`. The path contains `/v1` twice, once before `/projects` and once after `/invoke`. A URL that drops `/invoke`, or leaves out the project, `locations/global` or workspace segments, differs from the example. Confirm as well that `ANTHROPIC_GOOGLE_CLOUD_PROJECT`, `ANTHROPIC_GOOGLE_CLOUD_WORKSPACE_ID` and `SESSION_ID` are set, since all three are substituted into the path.

**Check the token.** The Bearer value here is a Google access token, printed by `gcloud auth application-default print-access-token` from application default credentials. A request copied from the `api.anthropic.com` version has the same header name but holds `$ANTHROPIC_API_KEY`, which is easy to overlook.

**Check the shared headers.** Three headers are identical to those in the direct and Claude Platform on AWS examples: `Content-Type: application/json`, `anthropic-version: 2026-10-21` and `anthropic-beta: managed-agents-2026-04-01`. Moving to Google Cloud is no reason to remove the beta header, which the example keeps.